`PUT /api/v2/pages/{id}` updates an existing Confluence Cloud page. The confluence-api skill in Anthropic's claude-tag-plugins repository gives its body as:

```
{"id","status","title","spaceId","parentId","body":{...},"version":{"number":<version you read + 1>,"message"}}
```

The `version.number` field must equal the version that was read plus 1, and `version` also carries a `message`. An update that does not increment the version gets a `409` response.